Scratch space under a temporary folder is where a print shop's administrator usually unpacks software, and his account is set to create files that only he can read. Both habits cause trouble when he updates the shop's order-proofing agent.

Self-hosted Claude Managed Agents on Docker Compose runs the new stack directly from the directory that holds the new archive, so that directory has to be a permanent one. File permissions matter too. The umask is the shell setting that limits the permissions of newly created files, and if it is stricter than `022`, the new stack doesn't start. Since his is stricter, he relaxes it before extracting the archive:

```bash
umask 022
```

An operator whose umask isn't stricter than `022` can leave it alone.